`{"type": "auto"}`, the Claude Managed Agents permission policy under which the server evaluates each tool call, comes with different advice for the two toolset kinds. For `agent_toolset_20260401`, the built-in tools, it is the recommended policy. For an `mcp_toolset`, which exposes a connected MCP server's tools, the advice is to keep the `always_ask` default unless the user asks for fewer approvals. The reason is that `auto` on an MCP toolset lets calls to a third-party service run with no one reviewing them.